**Q: The Investment Impact bullets on page 1 of the earnings-analysis report template are just quick one-liners, aren't they?**

No. The one-sentence items are the three key takeaways in the quick summary box. For Investment Impact, the main content of page 1, the earnings-analysis skill's template in anthropics/financial-services asks for 3-4 bullets, each starting with the ■ character, carrying a bold header, and followed by a paragraph-length explanation. The template's four examples cover the results beat and what drove it, the year-over-year margin change in basis points, guidance (raised, maintained or lowered) and what it implies, and the rating with its price target. One example header reads:

```
■ **Guidance raised / maintained / lowered - implies [interpretation]**
```